**PATH didn't change after I installed Claude Desktop on Windows. Is the install broken?**

*I had a terminal open the whole time, ran the installer, went back to that terminal, and PATH looks the same as before. Should I reinstall?*

Before doing anything else, open a new terminal window. On Windows, PATH updates apply only to terminal sessions started after the change, so the window you kept open during the Claude Desktop installation still has the old PATH. A freshly opened terminal picks up the update.